`amountBetween` is the range filter of a TRES Finance ledger URL, written `<min>,<max>`. The tres-ledger-link skill in the TRES Finance plugin for Claude Code requires exactly one comma in its value, even when the minimum or maximum is left empty. Its worked example for USD-only transfers of 50k or more leaves the upper side open and keeps the trailing comma:

```
https://<subdomain>.tres.finance/ledger?assetClasses=FIAT&amountBetween=50000,&amountAsset=USD
```